The digest skill of Anthropic's Enterprise Search plugin, which summarizes recent activity across a user's connected tools, tells Claude to always list action items first. Its stated reason is that they are the most actionable part of a digest. Action items include direct requests to the user, tasks assigned or due soon, questions awaiting the user's response and review requests. In the skill's output template, the action items section comes ahead of the decisions, topic groups, mentions and updated documents.